# Code Review: A SPIRE Server Change for Claude API Federation

**Pull request:** let a SPIRE-managed report generator call the Claude API through Workload Identity Federation (WIF) in `discovery` mode, where Anthropic reads an OIDC discovery document at a public HTTPS URL. The author plans to register `https://oidc-discovery.prod.example.com` as the federation issuer's `issuer_url` and submitted this configuration:

```text
server {
    trust_domain = "prod.example.com"
    # ...
}
```

**Comment 1 (blocking): `jwt_issuer` is missing.** The workload will present a JWT-SVID, the signed JWT that carries its SPIFFE identity. Anthropic requires `iss` and `iat` on that token, and the JWT-SVID spec mandates neither. SPIRE fills in `iat` automatically, but `iss` comes from the `jwt_issuer` server setting.

**Comment 2: use the registered URL.** The `iss` claim has to equal the `issuer_url`, and in `discovery` mode that is the discovery endpoint's public URL:

```text
server {
    trust_domain = "prod.example.com"
    jwt_issuer   = "https://oidc-discovery.prod.example.com"
    # ...
}
```

**Comment 3: is anything serving that hostname?** A default SPIRE install does not include the SPIRE OIDC Discovery Provider. It runs as a separate service alongside SPIRE Server, and `discovery` mode depends on it being deployed and publicly reachable over HTTPS. Please confirm that it is live.

**Comment 4: two items remain.** Once the provider is running, the SPIRE side needs three things, and the corrected file covers only the first, a `jwt_issuer` that matches the discovery URL. Still open are a registration entry for the report generator and a way for it to fetch a JWT-SVID with the Anthropic audience, `https://api.anthropic.com`.